`ClaudeSDKError` is the base exception class for all errors in the Python Agent SDK. It inherits directly from Python's built-in `Exception`. More specific SDK errors descend from it: `CLIConnectionError`, raised when the connection to Claude Code fails, and `ProcessError`, raised when the Claude Code process fails, both subclass it.

```python
class ClaudeSDKError(Exception):
    """Base error for Claude SDK."""
```